Every new chat starts the same way for Devon, who raises money for a literacy charity. He pastes a paragraph explaining that donor records are in one tool, award letters in another and budgets in a third.

The pasted paragraph can be retired with the `/where-things-live` skill, part of the Claude for Nonprofits plugin in Claude Cowork. The skill builds a map listing each kind of record and where it is kept. Once the map is saved, the plugin's other skills check it before asking where a record is. Devon needs memory turned on and a task that runs in the cloud, since without memory the map isn't saved for later chats. He can start with a request such as: "Can you ask me about each kind of record and put my answers in a map? Show me the map before you save it."